**`ANTHROPIC_BASE_URL` in Claude Code**

`ANTHROPIC_BASE_URL` is an environment variable that changes where Claude Code sends its requests. It comes up when routing Claude through an LLM gateway, a setup that the Claude Code LLM gateways guide covers. The model itself is selected through the `model` setting, the `--model` flag or the `/model` command.